`notes_last_updated` is the HubSpot deal property shown as "Last Activity Date". The business-pulse skill in Anthropic's Small Business plugin uses it to find deals gone cold: Claude calls `search_crm_objects` and filters for deals in an open stage whose `notes_last_updated` is more than 7 days ago. The skill warns that two plausible-looking names, `hs_last_activity_date` and `hs_lastactivitydate`, do not exist as properties.